**Q: Am I right that launch-your-agent shows me the overview page before the rest of the config files are written?**

Yes. Anthropic's launch-your-agent skill for Claude Code has Claude generate and open `agent-overview.html` immediately once you approve the brief, which is the read-back of your Claude Managed Agents design. The page is a static spec sheet of every primitive in use, such as the agent, rubric, tools, memory, schedule and evals. It comes first so that you have something to look at while the rest is built. The build sheet (`build-sheet.json`) and the other files are emitted after the page is open.